An estimated 8.1 million hours of annualized productivity gains, up more than 2x quarter over quarter, were credited to one assistant that nearly every Salesforce employee used (99%, in the figure Anthropic gave). The assistant was Slackbot, which is built into Slack and powered by Claude. Anthropic reported these numbers in its case study of Salesforce dated Oct 26 2026.